A freelance art director in Lisbon has used Freepik for years and wants to know what became of it and whether it can do more than supply stock files for her next campaign.

Freepik relaunched as Magnific in April 2026. Magnific is an AI creative platform based in Málaga, Spain, and it serves over a million paying subscribers. It brings together generative models for image, video, audio and 3D from many providers, wraps them in professional collaborative workflows and puts custom agents on top. Its library holds more than 250 million assets.

The mix of model types matters because one short piece draws on several of them. A 15-second launch video goes from a brief to a storyboard, images, video clips and a soundtrack, and each of those comes from a different kind of generative model.